A green light appears on a ceramics manufacturer's release board each time the event feed says a plugin check is over. One version turned green and then could not be served, while another has stayed grey for days.

Both symptoms come from how the Compliance API Activity Feed reports content scans in a Claude Enterprise organization. The event `claude_plugin_security_scan_completed` is emitted when a scan ends with `status: completed`, whatever its `assessment`, so the event signals a finished scan and not a favorable result. A scan that ends `errored` emits no event at all, which leaves a listener waiting indefinitely.

The board should take its color from the version's own `content_scan`, read through the Plugins API with `GET /v1/organizations/plugins/{plugin_id}/versions/{version}`, and repeat that read on a timer instead of relying on the event alone.